**What is a session in Claude Managed Agents, and what goes into one?**

A Session, found at `/v1/sessions`, is a stateful interaction with an agent. Three things go into it: the ID of an agent you created beforehand, an environment, and initial instructions. The agent is the stored definition of model, system prompt, tools, MCP servers and skills. The environment is the template used to provision the container where tools execute.

What comes out is an event stream. The conversation flows in and out as events: you send input such as a `user.message`, and you read the stream to follow what happens, including any errors, which appear there as `session.error` events.